A podcast producer named Tomás has a C++ program that sits in remote interviews on a Linux server. He wants it to begin capturing only once it is allowed to, and to say so when it isn't.

The Zoom plugin, a partner-built plugin in anthropics/knowledge-work-plugins, shows a check-then-start pattern in its Meeting SDK Linux reference. The app gets the recording controller from the meeting service and asks whether raw recording can begin:

```cpp
IMeetingRecordingController* recordCtrl = 
    m_pMeetingService->GetMeetingRecordingController();

SDKError canStart = recordCtrl->CanStartRawRecording();

if (canStart == SDKERR_SUCCESS) {
    recordCtrl->StartRawRecording();
    // Now subscribe to raw data
} else {
    std::cout << "Need host/cohost/recording permission" << std::endl;
}
```

`StartRawRecording()` runs only when `CanStartRawRecording()` returns `SDKERR_SUCCESS`, and subscribing to raw data comes after that. Any other result means the app needs host, co-host or recording permission.